**Is there a plugin for Riverside in the Claude marketplace, and is it something Anthropic has checked?**

Yes on both counts. The Claude marketplace lists a plugin named Riverside at claude.com/marketplace/plugins/riverside, and the listing carries the "Anthropic verified" label. The plugin is for Riverside, the podcast and recording platform. Its listed functions cover browsing recordings, searching transcripts, managing content, and publishing clips to YouTube, TikTok, and Instagram. Someone who records podcasts on Riverside and wants to reach that material through a Claude plugin can look for it in the marketplace under the platform's own name.